**Runbook: cleaning up a Claude organization after a Ping Identity email mismatch**

Use this runbook on Claude Enterprise plans and Console organizations with SCIM provisioning, once the PingOne or PingFederate attribute mapping is corrected and the full sync has finished. A mismatch between the provisioned email and the single sign-on (SSO) email can leave accounts behind.

**Leftovers that Claude's Support team handles**

- *Rogue free accounts* are free personal Claude accounts that people created inadvertently while organization creation was unrestricted. Ask Support to remove them.
- *Ghost accounts* are seats provisioned under the wrong email. Ask Support to deprovision them. If they occupy all contracted seats, new logins fail.

**Tasks for the administrator**

- Re-invite or re-provision affected people where needed after the ghost accounts are gone.
- Turn on "Restrict organization creation" in the organization's Identity and access settings to prevent further free accounts.
- Sample the provisioning log and confirm that each email has the format that SSO sends.
- Ask an affected person to clear browser cookies for claude.ai and log in through SSO.
- Confirm that no one is still creating a free account.

A person whose SCIM email is updated but who still cannot log in may be blocked by a rogue free org or a ghost account. Check for both, clear cookies and retry.

**Opening the Support request**

Include the organization's domain, the affected person's email and screenshots of the attribute mappings. Besides cleanup, Support is the right contact when SCIM and SSO attributes appear identical yet seats remain inaccessible, when you need to know which email Claude recorded during SCIM provisioning for specific people, and when an out-of-seats error appears although contracted seats are available.